**Using `usage` to compute cost per task**

The `usage` field on each Claude Messages API response is the input for measuring a multi-turn agent's cost per task. Convert it to a cost on every turn and add those amounts up for the task. Then total the task costs across the eval set and divide by the number of tasks, recording turns and correct answers as well. In this Python sketch, `usage_cost` is a helper written by the application, not an SDK function.

```python
cost += usage_cost(r.usage, model)   # inside the turn loop

total += cost                        # once per task
per_task = total / len(EVAL_CLAIMS)  # after all tasks
```